Block intentionally allows AI models to carry out a set of day-to-day actions: opening pull requests (PRs), reviewing code, and querying the company's logging systems and analytical databases. Bradley Axen, Head of AI Capabilities at Block, explained in an October 8, 2026 interview with Anthropic that these belong to a class of things worth enabling to make people productive, where blocking isn't worth it.